# Incident review: a refactor moved customer usage onto our bill

**Background.** Our contract-drafting product uses Linked billing, a beta feature of the Claude API through which linked customers pay Anthropic for usage in our product from their own Claude organizations. We divide each customer's traffic. Drafts that a customer asks for are billed to that customer, and the short summaries on our dashboard are ours to pay for. The feature permits this split because the payer is picked request by request.

**What happened.** A refactor merged the two request builders, and the merged version no longer added this object to drafting requests:

```json
"billing_policy": {"bill_to": "user_profile"}
```

The requests still named each customer's user profile (our record for that customer) in the `anthropic-user-profile-id` header, and they kept succeeding. Our own usage costs rose.

**Cause.** A body with no `billing_policy` is charged to the developer, exactly as `bill_to` set to `self` is. The header identifies the customer, while the body determines the payer, so the header alone changed nothing. An organization that Anthropic has limited to billing customers can't pay for requests itself, but ours has no such limit.

**Fix.** Drafting requests, sent as our operator service account, again carry all of the following:

1. The customer's user profile in `anthropic-user-profile-id`.
2. `bill_to` set to `user_profile` inside `billing_policy`.
3. The beta header `user-profiles-billing-2026-10-01`, which is required whenever `billing_policy` is sent.

Anthropic charges those requests to the customer's organization at that customer's own rates, under the Linked Billing Beta Terms. Summary requests omit `billing_policy`, need no beta header, and stay on our account.